**Q: I'm tidying up old Security posture attestations that predate the settings that blocked comments for us. Anything I could lose by accident?**

Yes, you could delete a comment that you cannot see. A comment is the written answer saved with an attestation on the Security posture page in claude.ai. An attestation made before your comment-blocking data-handling settings applied, such as those of a HIPAA-ready Enterprise plan, might have a comment that is still stored but hidden. Clearing the attestation deletes that comment. Attesting again is risky too: the page usually refuses that save, but if the save is not refused, it can delete the comment. If you might need the comment, contact your Anthropic account team before doing either.